**Launch log: four entries from publishing a Linked billing app**

Priya, an Admin, kept this log while publishing her team's Linked billing app, which customers link their organizations to for billing. The feature is in the Claude Platform OAuth beta, and her organization doesn't have invoiced billing, so Anthropic reviews the app.

**Entry 1.** Opened the app's page in the Claude Console and used **Prove your domain** in the checklist. It set the homepage and produced a DNS TXT record, which I added right away because a DNS change can take as long as 48 hours.

**Entry 2.** Couldn't publish at first: one tab held unsaved changes, and the Console requires saving them. After saving, I clicked **Submit for review**. The dialog box showed **Prove your domain**, so I clicked **Check**, saw **Proven**, and clicked **Continue**. Its steps appear only where they apply. **Include your connectors** is for choosing connectors to submit, and a checkbox accepts the Linked Billing Beta Terms, labeled Linked Billing Terms. I selected the checkbox and clicked **Submit for review** once more.

**Entry 3.** Status is **In review**. Our test users, the people allowed to link before launch, are still connected, and I added another one. Both would remain true after a **Not approved** result, though then I couldn't republish the app myself.

**Entry 4.** The app's page shows approval, and an email reached me, since Anthropic usually writes to the person who published. Status reads **Active** and **Who can link** reads **Any Claude user**. The **Test users** list is hidden now, but those testers' connections stayed.